**What does Solve Intelligence actually do, and where does Claude come in?**

Solve Intelligence is a medium-sized company in the legal industry, located in North America, that builds AI for patent work on the Claude Platform. Its product covers every stage of a patent's life. That includes drafting the application, answering office actions while the application is in prosecution, charting claims when a patent goes to litigation, and mapping patent portfolios against the competitive landscape. Claude is the model that handles much of the reading, reasoning and drafting across those stages, which leaves the attorneys who use the product free to concentrate on judgment and on their clients.